**Claude's paid plans in the Claude Help Center: Pro, Max, and Ultra**

The Claude Help Center, Anthropic's support site for Claude at support.claude.com, arranges its articles into collections. A collection is a named set of help articles on one subject, and it can hold smaller collections inside it. One of these collections is named "Pro, Max, and Ultra plans". It treats three plans together, the Pro plan, the Max plan and the Ultra plan, and it describes them as paid plans.

The collection states its purpose in a single line: "Compare paid plans, manage your subscription, and understand usage limits." That line names three subjects. The first is comparison, for a person who is weighing Pro, Max and Ultra against one another. The second is subscription management, and the third is usage limits.

Sixteen articles make up "Pro, Max, and Ultra plans", and they are divided among four smaller collections:

| Smaller collection | Articles |
|---|---|
| General | 10 |
| Pro plan | 3 |
| Max plan | 2 |
| Ultra plan | 1 |

General is the largest of the four and holds more than half of the articles. The remaining six articles sit under the name of an individual plan, so each of Claude's Pro, Max and Ultra plans has a smaller collection of its own in addition to General.